**`tools/list` and `recordings_list` as Zoom MCP checks**

`tools/list` is what the Zoom plugin's MCP OAuth setup guide names as the authority for the live Zoom MCP (Model Context Protocol) tool catalog, on the condition that the client exposes protocol inspection. `recordings_list` has a different role in the same verification: the guide offers it as a simple tool to run in order to confirm that the access token carries the correct MCP scopes.